**Before asking Claude Code to "Add a UI to my MCP tool"**

Requests such as "Add a UI to my MCP tool" or "Create an MCP App" ask Claude Code to build interactive UI that your MCP server shows in Claude conversations. To have the agent guided through that work, set up the plugin first. Add the marketplace:

```text
/plugin marketplace add modelcontextprotocol/ext-apps
```

Then install from it:

```text
/plugin install mcp-apps@mcp-apps
```

What you have installed is the MCP Apps skills plugin, and you can make either request after that.